`PermissionDecisionClassification` in the Claude Agent SDK for TypeScript gained `config` in version 0.3.336. The addition is meant for the host, the application that runs the SDK and answers permission requests. With `config`, the host can report a permission answer that it made by itself, without asking anyone.